When an app sends Zoom an authorization code that is expired or has been used before, the fix is to begin the OAuth flow again; the error returned in that case is `invalid_grant`. When the app's credentials are wrong, the developer should verify the client ID and secret; that failure appears as `invalid_client`. Both pairings of cause and remedy come from the table of common OAuth errors in the authentication guide of the Zoom plugin, published in Anthropic's knowledge-work-plugins repository.